Dev manages a neighborhood gym, and his brother-in-law Tom paints houses. Both want a website, and Dev asks whether a single tool that works with Claude could suit two such different lines of work.

Business Websites by Sitelas, a plugin in the Claude marketplace for building and running a business website from Claude, names both of their trades. According to its listing, the plugin is for local businesses, and it gives these examples: plumbers, electricians, HVAC, roofers, handymen, painters, landscapers, movers, auto shops, spas, gyms and clinics. Dev finds gyms on that list, and Tom finds painters. The list closes with "and other local businesses," so the twelve named types are not presented as the only ones the plugin serves.